Everything an AI model pays attention to has to sit inside a container of fixed size, and whatever falls outside that container is beyond the model's reach. The container is the context window. Claude Academy's AI Capabilities and Limitations course gives this property of generative AI models the name Working Memory, and it describes the context window itself as the AI's working memory.